After repairing a misconfigured server, an animation studio's engineer expects the stalled render-log analysis job to pick up again, and wonders how to get it moving.

The studio uses Claude Managed Agents with a self-hosted sandbox. Its session went idle with `stop_reason.type` `requires_action`, yet no `agent.tool_use` or `agent.mcp_tool_use` evaluated as `ask`, and no `agent.custom_tool_use`, was pending. That combination means the worker failed its claimed work item, typically through a memory-store mount error logged only on the worker host.

Recovery has three steps in order: surface the problem instead of continuing to wait, fix the worker host, and then send `user.interrupt`, which re-queues the work. With the TypeScript SDK, the last step is an ordinary event:

```ts
await client.beta.sessions.events.send(session.id, {
  events: [{ type: 'user.interrupt' }],
})
```

The engineer has finished the repair, so this call is the remaining step.